# Decision guide: can Claude Desktop's built-in SSH client reach your hosts?

Claude Desktop can make SSH remote session connections with the device's OpenSSH client or with its built-in client. In Claude Desktop 1.52386.0 or later, the `sshTransport` setting selects one client for every host: `system-openssh` or `builtin`. Check these points before you choose `builtin`.

**Does the host's entry rely on more than the basics?** From the entry in `~/.ssh/config`, the built-in client applies the hostname, port, user, identity file, SSH agent and `ProxyCommand`. With the OpenSSH client, `ssh` reads the entry itself.

**Is the host behind a bastion?** A host that is reached through an intermediate machine needs a `ProxyJump` or a `ProxyCommand` in its entry.

| Route setting | OpenSSH client | Built-in client |
| - | - | - |
| `ProxyJump` | Works | Doesn't work |
| `ProxyCommand` | Works | Works |

If your entries use `ProxyJump`, either keep the OpenSSH client or rewrite the route as a `ProxyCommand`.

**How do devices learn host keys?** The built-in client looks for the host's key as a plain entry in the device's `~/.ssh/known_hosts`. It shows no prompt to accept a new key, and `@cert-authority` entries aren't evaluated. If you rely on a host certificate authority, the OpenSSH client fits better. If you choose the built-in client, tell users to connect once from a terminal before they add the host in the app.

**Which app version do users run?** With the built-in client, a host reached through a `ProxyCommand` gets the same key check as a host reached directly, so it needs its key on record too. Before Claude Desktop 2.9939.0, the built-in client skipped host key verification for such hosts.